`results.jsonl` holds the per-instance values of an eval run on a Claude-powered app, and the headline number to report should be recomputed from those values by hand. An aggregate field in a manifest is not a trustworthy substitute. Aggregation mixups, such as a sum taken where a mean was intended, create phantom results that look exactly like a breakthrough until someone checks them against the raw per-case data.